Anthropic's doc-coauthoring skill, in the anthropics/skills GitHub repository, instructs Claude to act as an active guide who walks the user through three stages of writing a document. In Context Gathering, the user provides all relevant context while Claude asks clarifying questions. In Refinement & Structure, each part of the document is built iteratively through brainstorming and editing. In Reader Testing, the doc is tested with a fresh Claude that has no context, so that blind spots are caught before other people read it.